Before sending a season of race reports for bulk processing, a running-club developer wants to measure how large each request is. The requests oblige the model to call a function that saves finishing times, and even the measuring step fails on Claude Opus 5.5:

```
tool_choice: type "tool" and "any" are not supported for this model.
```

Forced tool use is rejected with this 400 in both forms: `tool_choice: {type: "any"}`, which demands some tool, and `{type: "tool", name: ...}`, which demands a named one. The models that reject it are Claude Fable 5.2 and 5.1, Claude Mythos 5.2 and 5.1, Claude Opus 5.6 and 5.5, and Claude Sonnet 5.6 and 5.5. The `count_tokens` endpoint and Batches return the same error, so neither route gets around it.

The request needs `{type: "auto"}` plus a prompt instruction to call the tool, or structured outputs.